**Incident review (illustrative): translations attached to the wrong articles**

*What happened.* A Go service sent news articles for translation through the Message Batches API on Claude Platform, which processes Messages API requests asynchronously. Editors found translations filed under unrelated headlines, and one failing request kept reappearing in each day's retry batch.

*First cause.* The service counted results as it read them and paired the nth result with the nth article. Batch results arrive in any order, so matching has to use `CustomID`, the identifier set on each request.

*Second cause.* Everything that had not succeeded went into the retry queue unchanged. An expired request does call for resubmission. An errored request whose type is `"invalid_request_error"` must be fixed first.

*The fix.*

```go
var retry, needsFix []string
stream := client.Messages.Batches.ResultsStreaming(ctx, batch.ID, anthropic.MessageBatchResultsParams{})
defer stream.Close()
for stream.Next() {
    result := stream.Current()
    switch r := result.Result.AsAny().(type) {
    case anthropic.MessageBatchSucceededResult:
        fmt.Println(result.CustomID, "blocks:", len(r.Message.Content))
    case anthropic.MessageBatchErroredResult:
        fmt.Println(result.CustomID, r.Error.Error.Type, r.Error.Error.Message)
        if r.Error.Error.Type == "invalid_request_error" {
            needsFix = append(needsFix, result.CustomID)
        }
    case anthropic.MessageBatchCanceledResult:
        fmt.Println(result.CustomID, "canceled")
    case anthropic.MessageBatchExpiredResult:
        retry = append(retry, result.CustomID)
    }
}
if err := stream.Err(); err != nil {
    log.Fatal(err)
}
fmt.Println(retry, needsFix)
```

The Go SDK's type switch on `result.Result.AsAny()` now separates all four outcomes, and the API error is read from the nested `r.Error.Error`. The revised reader also closes the stream with `defer` and checks `stream.Err()` once the loop finishes.